# Troubleshooting: sign-in problems on a direct connection in Claude for Microsoft 365

**Applies to:** the Claude add-in for Excel, PowerPoint, Word or Outlook when it is deployed with Bedrock direct, Vertex AI direct or Foundry direct.

## Symptom: an error appears at sign-in

Have IT check two assignments. The user's account must be in the group that the add-in was assigned to. If the organization requires it, the account must also be assigned to the add-in's enterprise application in Microsoft Entra ID.

## Check that the user chose the account that the path expects

| Path | Account to sign in with | What happens next |
| - | - | - |
| Bedrock direct | Microsoft work account | The Entra ID token is used to assume the admin-configured AWS role, and the add-in calls Amazon Bedrock. |
| Vertex AI direct | Google account authorized by the admin through the Google OAuth client created during setup | The add-in calls Vertex AI directly. |

A Bedrock user who asks for an AWS access key has misread the flow, because this path takes no separate AWS credentials.

## Symptom: a Microsoft sign-in prompt appears with keyless Foundry

Keyless Foundry sign-in authenticates each user with their own Entra ID token in place of a resource API key. A Microsoft prompt is expected when silent sign-in is not available, and on a first sign-in the add-in connects automatically after it.

The add-in also manages the token's lifetime. It acquires the token through Nested App Authentication inside Office, sends it to `<resource>.services.ai.azure.com` as `Authorization: Bearer`, and renews it silently ahead of expiry. If Azure rejects a token early, the add-in re-authenticates once.